**Value redaction in `managed_settings.settings`**

`managed_settings.settings`, the redacted JSON string that `OTEL_LOG_MANAGED_SETTINGS=1` adds to Claude Code's `claude_code.managed_settings_resolved` OpenTelemetry event (v2.1.274 or later), treats values by type. Booleans, numbers, and strings the schema restricts to a fixed set of options, such as `permissions.defaultMode`, are exported as-is. The exceptions are `sandbox.network.httpProxyPort` and `sandbox.network.socksProxyPort`, which become `"[REDACTED]"`. Every other string is also exported as `"[REDACTED]"`, including `model`, `apiKeyHelper`, every `env` value, every URL, and every command.